A participant who has been assigned to a breakout room still has to join it. In the Zoom Windows Meeting SDK workflow from the partner-built Zoom plugin in anthropics/knowledge-work-plugins, that join happens after the application receives the Attendee role, represented by an `IBOAttendee*` pointer. The pointer goes to a helper function:

```cpp
JoinMyBreakoutRoom(attendee);
```

This single call is all that the participant-side handler, `OnAttendeeRoleReceived(IBOAttendee* attendee)`, does.